When the safety classifiers of Claude Opus 5.6 decline a Messages API request, the developer can give another model a try at the same request. The permitted choices for that second attempt are `claude-opus-4-8`, `claude-opus-5`, and `claude-opus-5-5`. This retry is called fallback, and the developer picks between running it from the client (client-side fallback) and using the beta server-side fallback feature.